**A remote image address inside model output**

An author can keep their own code free of network requests and still embed eval content that names a remote resource. On a page hand-written for a `claude-api` skill eval or hillclimb run, embedded content must be just as unable to fetch anything as the page's own script. The safeguard is a `Content-Security-Policy` meta tag holding `default-src 'none'; script-src 'unsafe-inline'; style-src 'unsafe-inline'; img-src data:`. Pictures that the page does need are written into the file itself as `data:` URIs, the form this policy permits.